**I thought effort level in Claude Code was entirely my own setting. So why is it running at a different level than I chose?**

Your choice isn't always final, because an organization can limit the effort level for a model. When that happens, Claude Code uses another level and tells you:

```
Your organization limits effort for <model>, so Claude Code is using '<level>' instead of '<level>'
```

The first level in the message is the one in use, and the second is the one it replaces. The message also names the model that the limit applies to. A less descriptive error belongs to the same topic: `API Error: 400 Invalid effort level` also falls under organization effort limits, so look there if you see it.